The founder of a small web design studio sees the same client listed as late in both her accounting software and her card payment system. She can't tell whether the client owes her twice or once. The invoice-chase skill in Anthropic's small-business plugin warns that when Stripe is enabled and a customer appears in both QuickBooks accounts receivable (money owed by customers) and Stripe overdue, it may be the same invoice in two systems.

The skill gives Claude an order for matching. Invoice number comes first. If no number matches, the comparison moves to amount plus due date. When the result is still uncertain, the skill tells Claude to flag the case to the owner and to send only one reminder rather than two.